**Three levels of control: CLI, SDK and hand-written workers**

Self-hosted Claude Managed Agents (beta) depends on a worker, the program that takes sessions off the queue. There are three ways to get one.

The first is the `ant` command-line worker. It polls continuously, and it can give each session a sandbox of its own. Memory stores work, though only with default sync settings. Two capabilities are absent: it can't be triggered by webhooks, and it can't run custom tools.

One level up are the SDK workers in Python, TypeScript and Go. They match the CLI on always-on polling and sandbox per session, then add webhook triggering, custom tools and configurable memory store sync. A need for any of those three additions is the reason to leave the CLI.

The most control comes from calling the Environments Work endpoints yourself. A worker written this way inherits the jobs that an SDK worker would have handled. Among them, it acknowledges every work item, sends heartbeats, downloads the agent's skills, and stops the item when finished. It also has to respect the session's permission policy, executing only the tool calls that the policy allows. Results travel back as events of type `user.tool_result` or `user.custom_tool_result`.

Authors of such a worker have working code to study: `src/anthropic/lib/environments` in `anthropic-sdk-python`, `src/lib/environments` in `anthropic-sdk-typescript`, and `lib/environments` in `anthropic-sdk-go`.